Two pieces of software belong on a host before it can execute sessions for a Claude Code self-hosted environment, a Team and Enterprise public beta. One is Git, at version 2.24 or above, though some git options for production deployments have higher floors. The other is Claude Code itself, v2.1.224 at minimum, installed by any of the standard methods. The ordinary `claude` binary already contains the runner process. Releases before v2.1.224 won't work, since they have no knowledge of the `self-hosted-runner` subcommand.